**The checkout card in the Claude shopping agent**

The checkout card in Anthropic's commerce-agents shopping agent is a hand-off rather than a payment step. It links either to the business's own checkout route or to the commerce platform's hosted checkout URL, with one such URL per seller on a marketplace. The backend returns the URL and the host application renders it, so the model never sees the address.